`outcome_evaluation_start_id` is a field on the `span.outcome_evaluation_end` event in Claude Managed Agents (beta), and it normally holds an event ID such as `sevt_01def...`. When a `user.interrupt` arrives during an active outcome before evaluation has started, the `result` is `interrupted` and this field is an empty string. Code should check the value before using it as a lookup key.